**`approved` versus the echoed confirmation (Python)**

`approved` holds the IDs of calls that the client's own approval function allowed, in the Python reference client for Claude Managed Agents async tools. An echoed `"allow"` starts the worker for a custom tool marked `ask`, but the worker executes the tool only if the ID is in this set. Otherwise the `PermissionError` below is caught and sent as an error result. On the echo, `asked.pop(event.tool_use_id, None)` takes the call out of `asked`, the dictionary of calls awaiting confirmation, for an allow and a deny alike.

```python
if call.evaluated_permission == "ask" and call.id not in approved:
    raise PermissionError("this client didn't approve the call")
```